A health team leader notices that her review meetings always circle around the same couple of numbers while the rest go unread. Teams at the International Rescue Committee (IRC) previously worked from two or three indicators, the measures used to track health services. With the dashboard that the IRC built using Claude Enterprise, strategic planning for the pilot health team came to be informed by all core indicators. Kristy Crabtree, the IRC's global lead of technology for programs, said the change appeared early: "We saw really quickly, even in their first data review meeting, how health care workers went pretty immediately into, 'how can we think about this strategically'." The Burkina Faso dashboard was built from that team's own list of 15 core indicators.